Warp said in Anthropic's case study that its next focus was expanding support for teams using multiple agent harnesses with cross-agent memory. The team planned to add a persistent memory layer to its cloud platform so that agents don't start every task from scratch. "We want it to be multi-harness," said Suraj Gupta, Warp's Engineering Lead for Agent Quality.